404 (Request not authenticated) is how the Claude Compliance API answers a request that has no key, or whose key is neither a Compliance Access Key (`sk-ant-api01-...`) nor an Admin API key (`sk-ant-admin01-...`). A 401 is not returned in those cases. The rule covers every endpoint except two, organization settings and Security posture.